A language-tutoring startup edits its tutor's instructions every week. Staff testers should always get the newest edit, while paying students should stay on the revision that was approved. The developer has been keeping two copies of the tutor by hand.

One agent is enough, because the CreateSession request in Claude Managed Agents (beta, header `managed-agents-2026-04-01`) chooses the version. The request requires two fields, `agent` and `environment_id`. A string `agent` is shorthand for the latest version, which suits the testers:

```json
{ "agent": "agent_abc123", "environment_id": "env_abc123" }
```

An object of the form `{type: "agent", id, version}` names one specific version, which suits the students:

```json
{
  "agent": { "type": "agent", "id": "agent_abc123", "version": 4 },
  "environment_id": "env_abc123"
}
```

The field also accepts a third form, `agent_with_overrides`, for session-local changes to `model`, `system`, `tools`, `mcp_servers` or `skills`.